# Pairing session: a Windows developer sets up Claude API credentials

**Ines:** I'm on Windows and I want to call the Claude API from my own machine. How should I authenticate?

**Daniel:** For local development, the recommended route is signing in with `ant`, the Claude Platform CLI. On Windows you can install it inside Windows Subsystem for Linux, or WSL.

**Ines:** With Homebrew, like you did?

**Daniel:** `brew install anthropics/tap/ant` is the macOS option. Inside WSL, use the curl installer, which covers macOS, Linux and WSL:

```bash
curl -fsSL https://platform.claude.com/install/ant.sh | sh
```

**Ines:** It's installed. What comes next?

**Daniel:** Run `ant auth login`. It opens your browser. Since this is your first time, you'll select an organization if you're in more than one, and after that a workspace.

**Ines:** Done. I'll run my script from Windows as usual.

**Daniel:** Run it inside WSL instead. When you sign in with the CLI in WSL, your code has to run there too so that it finds the sign-in.

**Ines:** Is there an alternative to signing in?

**Daniel:** You can create an API key and export it:

```bash
export ANTHROPIC_API_KEY="sk-ant-..."
```

The SDK and the CLI both read that variable with no extra code. The `export` lasts only for the current shell session. Setting it for every new shell, or on Windows, is covered on the CLI authentication options page.

**Ines:** And once this script moves into our CI pipeline?

**Daniel:** Code running in CI, or on a server with an identity provider, should use Workload Identity Federation instead of the CLI sign-in.